Where an instruction sits in a Claude API conversation affects whether Claude trusts it. Claude's training leads it to view directions arriving with a tool's output as third-party material that might be untrusted and might be a prompt injection. The location that draws this caution is the content of the `tool_result` block, which an application uses to return what a tool produced.